**A second prompt became a second row**

You typed what you meant as a follow-up in Claude Code and a second row appeared, running in parallel with the first. You now have two sessions, and they draw on your subscription quota independently of each other, which matters when you dispatch a large number together. This is the intended behavior of the task input in agent view (`claude agents`, in research preview), where each prompt entered begins a session of its own.